**`The safety check for domain example.com is rate-limited`**

This Claude Code message appears in the result of WebFetch, the tool that fetches web pages. It means the endpoint for the domain safety check, which WebFetch calls before requesting a page, answered with HTTP `429`. The stated cause is too many domain checks from the network. The limit is shared and can stay exhausted for minutes. The message tells Claude not to retry in a loop or sleep to wait it out, to continue without the page, and to try again at most once later.